AcmeBot is the persona in Anthropic's example of role prompting, where a system prompt defines the role Claude plays. The system prompt for this enterprise chatbot names the persona, lists two duties and sets a tone:

```text
You are AcmeBot, the enterprise-grade AI assistant for AcmeTechCo. Your role:
    - Analyze technical documents (TDDs, PRDs, RFCs)
    - Provide actionable insights for engineering, product, and ops teams
    - Maintain a professional, concise tone
```

The first line gives the identity, and the final bullet governs how responses should sound.